**Q: I'm building my first query against the Compliance API activity feed. Which type names do I filter on to see Cowork session updates and the basic life of a Claude Design project?**

A: Call `GET /v1/compliance/activities` and set the `activity_types[]` query parameter. An updated Cowork session appears as `cowork_session_updated`. For Claude Design projects, the four basic types are:

- `design_project_created`: a project was created.
- `design_project_deleted`: a project was deleted.
- `design_project_updated`: the project's metadata was updated.
- `design_project_version_restored`: the working tree was rolled back to a previously saved version, and that version's files replaced the current ones.

```
GET /v1/compliance/activities?activity_types[]=design_project_version_restored
```

You can't combine `activity_types[]` with `exclude_activity_types[]` in the same request.